# Why a corrected message is still blocked: Inference hooks and conversation history

Inference hooks let a Claude Enterprise organization send governed prompts to an AI security server, an HTTPS service that returns a verdict before inference runs. Two properties of the system explain what a user experiences after a denial.

First, a verdict is either allow or deny. The server cannot rewrite the prompt or redact the offending passage and let the rest through, so only the user can take the content out.

Second, every request carries the entire conversation. The denied message travels along with each later message, and a server that evaluates the whole transcript keeps denying them. The conversation continues only after the denied content, including any file Claude would read again, is gone from what the app sends next.

## Editing instead of appending

In claude.ai, which includes Claude Desktop and the mobile apps, a cleaned-up copy sent as a new message does not help, because the original still sits above it. The user edits the denied message or an earlier one, or opens a new chat.

## Attachments come back

Files need separate attention, and the apps treat them differently:

- **claude.ai on the web and Claude Desktop:** editing a message resends its attachments unless the user removes them.
- **Cowork:** the user edits the denied message when it is their latest one, and that edit resends the attached files. **Restart from here** sends the whole message again with no change. When the denied content is in a file or in an earlier message, the user selects **New task**.

A Cowork user whose attached spreadsheet triggered the denial therefore gains nothing from rewording the text. **New task** is the way forward.